**What should I actually type to get Claude Cowork to triage an NDA? My own attempts come back as long memos.**

With your NDA playbook in the working folder, use this prompt:

```
Triage this NDA against our NDA playbook. For each criterion in the playbook, mark whether this paper meets our standard. If everything passes, mark it cleared and route for signature. If anything is off-standard, list only the exceptions with a one-line reason each so counsel reviews just those.
```

Three phrases do the work. "Each criterion in the playbook" makes your playbook a fixed checklist, so every NDA is screened the same way. The cleared-or-exceptions choice is a binary decision, which lets standard paper move without a lawyer touching it. "One-line reason each" solves your memo problem: the exception list can be scanned, and counsel opens the file knowing which clause to go to.